**Our bootstrap server rejects valid Entra tokens from Claude Desktop**

*I've written plenty of token validation, and this token is fine as far as I can tell. Yet the server logs `unexpected "iss"` on some attempts at a fix and `unexpected "aud"` on others. Where should I look?*

Check the token version on the Entra app registration. When the bootstrap server that supplies Claude Desktop's configuration logs either message for a valid token, the likely cause is that the registration's accepted-token-version is still at its default.

There are two ways to resolve it. One is to open the registration's Manifest and set the accepted-token-version to `2`. The other is to change your server so that it accepts both the v1 forms (`sts.windows.net` / `api://CLIENT_ID`) and the v2 forms.